**An escape room designer gets a finished report**

An escape room business has an assistant on Claude Sonnet 5.5 that can read uploaded files and create new ones. The owner drops in floor plans and past puzzle notes with a loose message inviting it to run with them. A formatted report comes back, although a handful of themes to think over was the goal.

Open-ended requests can have this effect on Claude Sonnet 5.5: it may start building a presentation, report, or video when the person wanted only ideas. The owner can state in the message that ideas or a plan should come first. The developer can also cover every user by adding this to the system prompt:

```text
When the user asks for ideas, options, or a plan, give them that and stop. Don't start building or changing anything until they say to go ahead.
```